Whether a mid-task hint gets through while the agent is waiting on the client depends on how the Claude Managed Agents (beta) session was set up. Without async tools, the hint, a `user.message` sent during an outcome (rubric-graded work), fails with a 400, because the waiting session accepts nothing but settle events. With async tools, the same message is usually accepted. Queuing the next `user.define_outcome` during the wait draws a 400 too. The waiting state is the one reported as `stop_reason: requires_action`.